**Q: Was MCP's object-only schema rule just an annoyance, or did it break anything?**

A: It led to real bugs. Model Context Protocol (MCP) proposal SEP-2106 (created 2026-01-06, Final) cites two that resulted from the workarounds in FastMCP, a popular Python SDK for MCP, which auto-wrapped non-object tool returns to satisfy the object-only restriction:

- **Issue #2455:** `$ref` schemas (schemas defined by reference) without `type: object` broke all tools on the server.
- **Issue #2421:** unexpected `{"result": ...}` wrapping confused users.

SEP-2106 used these issues to show that the friction was not theoretical. It dropped the `type: "object"` requirement for `outputSchema` and let a tool result's `structuredContent` be any JSON value that conforms to that schema.